An IT support engineer, Dmitri, gets a ticket from a developer on a Claude Code version older than v2.1.280. The developer had kept an inventory of her personal skills, which are folders holding `SKILL.md` instruction files, in a file named `manifest.json` inside `~/.claude/skills/`. The skills named in that inventory vanished from the directory and stopped loading.

The file name explains the symptom. Before v2.1.280, a file called `manifest.json` in `~/.claude/skills/` caused Claude Code to move the skill folders that the file listed into a timestamped folder under `~/.claude/skills/.trash/`, and those skills stopped loading.

Dmitri tells her to open `~/.claude/skills/.trash/`, find the timestamped folder, and move each skill folder back into `~/.claude/skills/`. He adds that she must do it before Claude Code deletes the trashed folder.